The `example-skill` template in Anthropic's claude-plugins-official repository lists four frontmatter fields for the SKILL.md file of a Claude Code plugin skill. `name` is required and is the skill identifier. `description` is also required and holds the trigger conditions for when Claude should use the skill. `version` is optional and takes a semantic version number, while `license` is optional and holds license information or a reference. The example-plugin's README shows three of the fields in use:

```yaml
---
name: skill-name
description: Trigger conditions for this skill
version: 1.0.0
---
```